**Q: When I'm logging tool calls, how do I tell whether Claude made a call itself or something on the server side made it?**

Look at the optional `caller` field on the tool use block. In the Claude beta Messages API, the type `BetaToolUseCaller` says which party invoked the tool call: the model directly, or a server tool on its behalf. It is a union of three types, `BetaDirectCaller`, `BetaServerToolCaller` and `BetaServerToolCaller20260120`. The field appears on toolset blocks such as `BetaComputerKeyToolUseBlock` and `BetaBrowserCloseTabToolUseBlock`, and the general `BetaToolUseBlock` has an optional `caller` with the same three member types. Because `caller` is optional, logging code should handle blocks that don't include it.